**`claudeCodeProcessWrapperEnabled` on devices that connect over SSH**

`claudeCodeProcessWrapperEnabled` on the device decides whether Claude Desktop on 3P uses a corporate launcher that an SSH host's managed settings name. Where the key is `false` or missing, the device ignores that launcher, whether or not the organization manages the device. If the device's inference credential is a kind that is refused on a remote host, Claude Desktop refuses the SSH session at the start. With any other kind, it starts the Claude Code engine on the host directly, using that credential or the user's AWS or Google sign-in on the host.